**How do I describe my function's arguments to Claude?**

*I have a weather lookup that takes a city name. How does it get declared for the Claude Messages API?*

Add an object to the request's `tools` array with three fields: `name`, `description` and `input_schema`. The last one is a JSON Schema describing the arguments:

```json
{
  "name": "get_weather",
  "description": "Get the weather forecast for a city.",
  "input_schema": {
    "type": "object",
    "properties": { "city": { "type": "string" } },
    "required": ["city"]
  }
}
```

Here `name` identifies the tool as `get_weather`, and `description` says in plain words what it does. The schema declares an object with one string property, `city`, and lists that property under `required`. When Claude calls the tool, the call carries the same `name` and an `input` such as `{ "city": "San Francisco" }`.